**I have two Claude accounts, one for side projects and one for everyday use. Does the monthly recap merge them?**

No, they stay separate. When you use more than one Claude account, each account's monthly recap (the usage summary under Reflect in Settings) covers that account only. The recap on your everyday account won't reflect the side-project chats, and the reverse holds too, which can explain why a stat or topic percentage looks different from what you expected. Each account gets a recap only if it is on a Free, Pro, Max or Ultra plan with memory on.